Support tickets at a talent-agency tool share a pattern: summaries work for some contracts and never appear for others. The failing ones arrived as Word attachments or plain text files. The Python service extracts text only with `pypdf`, a PDF library, before sending it to Claude Opus 5.6 through the Claude API:

```python
reader = pypdf.PdfReader(pdf_file)
text = "\n".join([page.extract_text() for page in reader.pages])
```

The gap lies in data preparation. Real-world legal documents might come in a variety of formats, such as PDFs, Word documents and text files, and a production summarization pipeline built on Claude must be able to convert all of the file formats it expects to receive. The developer should list the formats that agents send and add a conversion path for each, so that every contract becomes clean text before the summarization prompt is built.